**Worked example: pricing a 24-second Topaz upscale in QuickDesign**

Suppose a finished 24-second video is to be upscaled with `topaz-video-upscale`, the Topaz model that the QuickDesign CLI offers for raising video resolution. The QuickDesign skill in the claude-plugins-community repository lists a per-second price that depends on resolution, and multiplying by the duration gives the total.

| Resolution | Credits per second | 24 seconds | 24 seconds with `--fps60` |
|---|---|---|---|
| 720p | 1 | 24 | 48 |
| 1080p | 2 | 48 | 96 |
| 4K | 8 | 192 | 384 |

The last column reflects the 60fps multiplier, which doubles the cost whenever `--fps60` is set. For the 4K case, that adds 192 credits. The skill's advice is to pay it only when the video will really be played back at 60fps. Most social platforms run at 30fps, it notes, so the increase is wasted there, and short-form social video should stay at its native 24 or 30fps unless the platform requires something else.

The CLI can confirm the two 4K figures and show the model's live record:

```bash
quickdesign cost topaz-video-upscale -d 24 -r 4k
quickdesign cost topaz-video-upscale -d 24 -r 4k --fps60
quickdesign video models | jq '.data[] | select(.slug=="topaz-video-upscale")'
```

One more check covers the alternative. A similar model, `bytedance-video-upscale`, has its own cost ladder and a `pro_multiplier`, so the table above does not apply to it. This command compares the upscalers:

```bash
quickdesign cost --category video_upscale
```